**How to build a cost sheet for switching between Claude models**

A spreadsheet that compares Claude Fable 5.2 with its neighbors needs per-model values, because several prices do not follow one shared rule. Prices below are per million tokens (MTok).

1. **Enter base prices.** Claude Fable 5.2 is $8 for input and $40 for output. Claude Opus 5.6 is $4 and $20, Claude Sonnet 5.6 is $2 and $10, and Claude Haiku 5.5 starts from $0.10 and $0.50.

2. **Give the cache-read rate its own column.** A prompt cache read is billed as a share of base input, and the share varies. Use 2.5% for Claude Fable 5.2, Claude Fable 5.1, Claude Mythos 5.2 and Claude Mythos 5.1. Use 5% for Claude Opus 5.6, Claude Opus 5.5, Claude Sonnet 5.6 and Claude Sonnet 5.5. Other models take 10%.

3. **Compute the read price.** Claude Fable 5.2 gives $8 × 2.5% = $0.20. Claude Opus 5.6 gives $4 × 5% = $0.20, the same figure despite a base price half as high. Claude Sonnet 5.6 gives $2 × 5% = $0.10.

4. **Add cache writes.** On Claude Fable 5.2, the 5-minute write costs $10 / MTok and the 1-hour write costs $16 / MTok. Both exceed the $8 base input price, so the saving comes from later reads.

5. **Convert words to tokens correctly.** If your volume is measured in words, use the current tokenizer, which arrived with Claude Opus 4.7: about 555k words, or 2.5M Unicode characters, per 1M tokens. The older figure of about 750k words applies to models before it and would understate token counts.

Context size needs no column for these four models, since Claude Fable 5.2, Claude Opus 5.6, Claude Sonnet 5.6 and Claude Haiku 5.5 each have a 1M-token window.